Months into a data-pipeline effort, Kofi is tidying his Claude project. He wants to change which code new tasks clone, reread the goal he wrote at the start, and find out which task consumed the most tokens.

Projects are in public beta on Pro, Max, Ultra, Team and Enterprise plans. Claude starts a thread for each task, and threads that run as cloud sessions are cloud threads. Kofi opens **Project settings** from the gear in the project header and visits three sections.

Environment holds **Repositories in every thread**, the repositories that new cloud threads clone, and **Cloud environment**, the environment that new cloud threads run in. Memory holds **Initial goal**, the project's one-line goal, along with the project's memory files. Usage shows token use by thread, which answers his question about the heaviest task.